A two-person team is building a homework helper that looks things up online, opens linked pages and runs small calculations. They would rather not operate a search backend, a page fetcher and a sandbox.

Server-executed tools in the Claude API are the approach for web search, web fetch and a code sandbox. The tools are `web_search`, `web_fetch` and `code_execution`. Anthropic handles execution, and the application reads the results instead of producing them.

The team enables the tools in the request and never constructs a `tool_result` block for them. Responses contain `server_tool_use` blocks that show what ran and what came back. Usually the work is finished on arrival. One main exception is `stop_reason: "pause_turn"`, where the app re-sends the conversation with the paused response. Another is a turn that also calls a tool the application runs itself.